When a company wants its members to work with a particular bundle of Claude skills, MCP connectors, commands, and agents, it doesn't have to leave the install to each person. It can require that bundle, called a plugin, or have it installed by default, or simply make it available to members. Those three options belong to managing plugins for an organization. Related controls on Team and Enterprise plans rest with an Owner, who determines the sources that members are shown and whether they're allowed to add sources of their own.